Chiara, a postdoc in a cell biology lab, keeps a dozen browser tabs open for protein, compound and literature databases and pastes results into Claude by hand. She wants Claude to call scientific resources itself while she works through competing hypotheses.

The ToolUniverse integration, also called the ToolUniverse MCP, is built for that. It gives Claude access to a library of 600+ vetted scientific tools for exploring large hypothesis spaces, comparing hypotheses and iterating on analysis. The integration is offered as a desktop extension in the Claude Desktop App, and it depends on Claude's ability to use local connectors through a desktop extension. Chiara therefore needs the Claude Desktop App, where she installs ToolUniverse from Settings > Extensions. The data comes from third-party databases and services, and ToolUniverse disclaims responsibility for their accuracy, completeness or continued availability.